When two updates to the same Claude Tag Bundle are sent through Anthropic's beta organization API, the one that comes later prevails. A separate rule covers the Bundles that are managed in claude.ai: trying to update such a Bundle gets a 400 response. Both rules hold whether the request changes the Bundle's name, description or instructions (Update Bundle), its Plugins (Update Bundle Plugins), or its GitHub repositories (Update Bundle Repositories).